Triage, a skeptic, review, repair and a GitHub Actions workflow belong to the full application that accompanies the Claude Agent SDK code review recipe. The notebook itself, `pr_review_crew.ipynb` in anthropics/claude-cookbooks, follows one pull request through three steps. The complete app sits in a different GitHub repository, anthropics/claude-quickstarts, in the directory called `pr-review-crew`.